World Wide Technology's sales operations team built Claude automations that work across supplier platforms and WWT's own systems, starting with routine quotes. In an early pilot on a few programs, the automations prepared 300 to 400 quotes a month, according to Anthropic's case study. A quote that once took an advisor 20 to 30 minutes to assemble was ready for that advisor's review in about 5 minutes. The case study headlines the result as 75% faster.